# Questions and answers on the `usage` fields for Claude prompt caching

**Where does the Claude API report whether caching worked?**
The Messages API reports it in the `usage` object of the response. A streamed response carries the same information in its `message_start` event. Three fields matter: `cache_creation_input_tokens`, `cache_read_input_tokens` and `input_tokens`.

**How do the two cache fields differ?**
Both describe tokens that sit before the cache breakpoint, the point in the prompt set by `cache_control`. `cache_creation_input_tokens` counts writes, meaning tokens stored when the request creates a new cache entry. `cache_read_input_tokens` counts reads, meaning tokens that were already cached and were retrieved for this request.

**Why does `input_tokens` show 50 for a very long prompt?**
That field covers only what follows the last breakpoint, the tokens that were neither read from the cache nor used to create an entry. It is not the size of the whole prompt. When caching works well it is typically far smaller than the total input, and that difference has to be understood when reasoning about costs and rate limits.

**How is the full prompt size recovered?**
The three fields are added together:

```text
total_input_tokens = cache_read_input_tokens + cache_creation_input_tokens + input_tokens
```

Take a request that reads 100,000 tokens from the cache, writes nothing new, and ends with a 50-token user message after the breakpoint. Its fields are 100,000, 0 and 50, so the API processed 100,050 input tokens.

**What if both cache fields are 0?**
The prompt was not cached. The likely cause is that it is shorter than the model's minimum cacheable length, a case in which the API returns no error.